**Why some Claude requests carry a dated opt-in value**

New model capabilities and experimental features on Claude Platform can be used before they join the standard API, provided the request asks for them. Take server-held conversations: a Messages API request can send only its new messages and let the API rebuild the rest, a feature called message threads that is still in beta. To use it, the request includes `message-threads-2026-08-12`. Values of this kind, which grant early access to features outside the standard API, are called beta headers.